# Specification: rebuilding Claude's `content` array from raw stream events

This specification is for a service that reads the Messages API's server-sent events directly and reassembles the message. Amazon Bedrock's `bedrock-runtime` endpoint is out of scope, since it does not stream plain server-sent events.

**1. Envelope.** The stream begins with one `message_start` and ends with one `message_stop`. Content blocks come in between, potentially several, followed by one or more `message_delta` events.

**2. Blocks.** Each block is bracketed by `content_block_start` and `content_block_stop`, with potentially multiple `content_block_delta` events inside. The service keys its state on `index`, the block's position in the final `content` array.

**3. Deltas.** A `content_block_delta` event holds a `delta` whose `type` determines how the block at that `index` is updated.

| `delta.type` | Field to read | Block it updates |
|---|---|---|
| `text_delta` | `text` | text |
| `input_json_delta` | `partial_json` | `tool_use` |
| `thinking_delta` | `thinking` | thinking |
| `signature_delta` | `signature` | thinking |

**4. Text blocks.** A text block opens with an empty string, as in `{"type": "content_block_start", "index": 0, "content_block": {"type": "text", "text": ""}}`. The service appends each fragment, for example `"Hello"` and then `"!"`, until `{"type": "content_block_stop", "index": 0}` arrives.

**5. Thinking blocks.** Values from `thinking_delta` events are appended to the block's `thinking` field. The `signature_delta` comes immediately before the block's stop event. It is stored separately from the text, because it is the signature with which the API verifies the block's integrity.

**6. Exceptions.** Some blocks, such as `web_search_tool_result`, arrive whole with no deltas, and a `tool_use` block can remain open without a stop event.